Returning customers of a bespoke tailor shouldn't have to repeat their fabric preferences, so the shop's developer wants the styling agent to carry notes between conversations. The agent already runs fine on a MacBook that passed the basic host checklist.

Claude Managed Agents (beta) covers this with memory stores, which a worker for a `self_hosted` environment can use. When the worker claims a session, it creates a local copy of each attached store at `/mnt/memory/<store>/`, one directory per store.

Passing the basic checklist isn't sufficient, though. A Linux or macOS host with `/bin/bash` at that exact path is the base requirement for all workers, and memory stores add requirements of their own. On macOS in particular, the host must be prepared first, so that preparation comes before the developer attaches a store.